**System blocks mid-conversation and system streaming events in Java**

System blocks placed in the middle of a conversation became supported in Java on 2026-05-28, together with claude-opus-4-8 and output token details under `usage.output_tokens_details`. Those three came in Anthropic Java SDK 2.35.0. Handling of streaming events of type `system.message` followed on 2026-06-24, when the client gained it in release 2.44.0.